**Q: I'm using the MCP Inspector from another machine. I forwarded the web port and everything loads except MCP Apps. What else has to be reachable?**

The sandbox port. MCP Apps rely on a sandbox that listens separately from the web UI, on port `6275` by default, and you can change that with `MCP_SANDBOX_PORT`. When the MCP Inspector is hosted off loopback, expose or forward this port alongside the web port.

Check the address in your browser too. MCP Apps can't render at a bare IPv6 literal, because a bracketed IPv6 literal isn't a valid host-source in a Content Security Policy (CSP). Browse to a hostname or an IPv4 address instead.